# Screen inventory for a Sign in with Claude button

Product designers adding Sign in with Claude need to plan what a user can see after returning from `auth.claude.com`. The feature is a Beta Service, so these behaviors can change. Two ID token claims appear below: `sub`, the user's identifier, and `email_verified`, which is `true` or absent.

**Error page.** The back end compares the callback's `state` with the value in that browser's own session, never looking it up by the callback's `state`, since a forwarded link could then sign the user in as another person. It also checks `iss`, the issuer. When either is missing or wrong, redirect here so that the one-time code leaves the address bar.

**"Sign-in didn't complete" message.** A declined request returns `error=access_denied` and an `error_description` in place of a `code`, with `iss` and `state` still attached. Avoid wording such as "You declined," because the same error comes back when the user can't approve the request.

**Privacy policy and terms.** Show these when the `sub` is new and no account has the user's email address. Create the account afterward.

**Ownership login.** This screen is for a new `sub` whose address matches an existing account while `email_verified` is absent. The user logs in to that account once, even if the browser is already logged in to it. A login to some other account must not produce a link. An existing browser login is never sufficient grounds by itself for storing the `sub` on an account.

**No screen.** If a new `sub` comes with a matching address and `email_verified` set to `true`, the app uses that account with no extra login.

Whether the account is new or existing, the app stores the `sub` on it and then starts its own session.